Worldwide availability with two exceptions is the stated reach of one memory plugin in the Claude marketplace on claude.com. The first exception covers places where applicable law prohibits it, and the second covers places unsupported by the maker's service providers. The plugin whose listing sets out these terms is Vertiso Memory, a memory layer for AI agents.